Atlassian's interactive connector for Claude lets a user open a Confluence page beside the chat, ask Claude to write and edit, and review Claude's changes live on the page. Notion's interactive connector lets a user ask Claude to create a Notion doc or database. The user can build it as they chat or edit it themselves, without leaving Claude. Anthropic described both as available on November 10, 2026.